**Where the one-time relay token for an MCP tunnel appears**

Creating a tunnel in Anthropic's MCP (Model Context Protocol) tunnels beta produces a response that includes a one-time relay credential, in a field named `token`. The Ruby SDK started returning it in the create response with release 1.75.0, dated 2026-09-30. In that same beta update, Tunnel gained an object that callers can read but cannot set, called `transport`.